**Background tasks in the Python Agent SDK**

Some of an agent's work is tracked outside the main turn. The Python Agent SDK calls such work a *background task*. Examples include a backgrounded Bash command, a Monitor watch, a subagent spawned through the Agent tool, and a remote agent. When one begins, the SDK emits a `TaskStartedMessage`, a dataclass that subclasses `SystemMessage`. The word "Task" in the class name has no connection to the rename of the `Task` tool to `Agent`.

```python
@dataclass
class TaskStartedMessage(SystemMessage):
    task_id: str
    description: str
    uuid: str
    session_id: str
    tool_use_id: str | None = None
    task_type: str | None = None
```

`task_id` identifies the task, while `uuid` identifies this one message. `tool_use_id`, when present, holds the associated tool use ID. The kind of task appears in `task_type`, whose values include:

- `"local_bash"` for background Bash commands and also for Monitor watches
- `"local_agent"` for subagents
- `"mcp_task"` for background MCP tool calls
- `"remote_agent"`

Because the field is optional and these values are examples, code that branches on `task_type` needs a fallback.

Token and timing data for a task is expressed as `TaskUsage`, a TypedDict with three integer keys: `total_tokens`, `tool_uses` and `duration_ms`. A TypedDict is read with brackets, as in `usage["duration_ms"]`. The start message has no usage field. `TaskUsage` appears as `usage` on `TaskProgressMessage`, and optionally on `TaskNotificationMessage`. For a subagent, `total_tokens` covers its latest API request on progress messages and its final API request on the notification.